The average-gap comparison, which sets the mean time between requests against the cache TTL (time to live), is a weak way to estimate Claude prompt cache hit rate. Its flaw is that it ignores burstiness. Two methods beat it. With logged timestamps, simulate the TTL walk: sort them and count a hit for each gap to the previous request that is <= TTL. With only aggregate volume, use the Poisson approximation `1 - e^(-lambda·TTL)`, where lambda is requests per second.